The numbers don't add up at a travel-booking aggregator. An engineer added a large batch of airline hosts for Claude in Slack, and the nightly mirror, built from change records, holds fewer than she entered.

Claude Tag rule events in the Activity Feed can cut a long list, and they say so. `hosts_truncated` is `true` when the `hosts` list was cut, and `ports_truncated` is `true` when the `ports` list was. The mirror job should check both flags on every `ccr_agent_proxy_rule_created` and `ccr_agent_proxy_rule_updated` event before it trusts the lists.

With a flag set, the matching list is incomplete, so a host or port missing from it may still belong to the domain entry and shouldn't be reported as removed. The feed needs the Compliance API to be on, and the Claude Tag API is a beta available only to Claude Enterprise organizations.